Clicking **Restart from here** three times hasn't unstuck a Cowork task for the developer of a theater's seating-chart tool. Each attempt returns the same blocked-by-policy message.

The theater is a Claude Enterprise organization using Inference hooks, so its AI security server gives an allow or deny verdict on each governed request, and each request includes the whole conversation. **Restart from here** resends the entire message unchanged, which gives the server the same content to deny.

The fix in Cowork depends on where that content sits. If the denied message is the user's latest one, the user edits it, keeping in mind that the edit resends attached files. If the content is in a file or in an earlier message, the user selects **New task**. Here the flagged text is inside an attached venue contract, so the developer selects **New task** and leaves that file out.